To keep stored chats tidy, a car-restoration parts finder does some housekeeping between turns. It shortens the owner's first long message, removes a catalog search tool once it seems finished, and adds the car's model year to the instructions at the top.

All three changes are history edits, and on the Claude Messages API they carry a risk when thinking is in use. Claude's reasoning comes back in thinking blocks, which the app returns so that Claude can pick up that work in a later turn. Changing the system prompt, the tools, or earlier messages can make the thinking blocks that come after the change invalid.

Not every edit has this effect, and the preserved thinking rules say which edits are safe. The developer checks each housekeeping step against those rules before keeping it in the app.